**Q: Claude Code skills only load when they're used, so I can make mine as long as I like, right?**

That is only half of the picture. A skill's body does load only when the skill is used, so long material costs almost nothing before that point. After it loads, though, the content stays in context across turns, and each line becomes a token cost that recurs.

Keep the body of `SKILL.md` concise. State what Claude should do, and leave out narration about how or why. "Return consistent error formats" is the right style: one short instruction. Apply the same conciseness test to a skill body that you would apply to the content of your CLAUDE.md file.